An internal status page at a coworking-space company shows every collection of notes its front-desk agents have ever had. The count is short: the collections for three closed locations are missing.

Those collections are Claude Managed Agents memory stores (beta), and the closed locations' stores were archived, which made them read-only. Listing returns the stores in the workspace but excludes archived ones by default. Setting `include_archived` to `true` brings them into the results. In Python:

```python
for memory_store in client.beta.memory_stores.list(include_archived=True):
    print(memory_store.id, memory_store.name, memory_store.archived_at)
```

Each listed store exposes `id`, `name` and `archived_at`, which covers the columns of the status page. The flag is spelled `includeArchived` in Java and PHP and `IncludeArchived` in C# and Go. It changes only what is listed; archiving itself can't be reversed.